**My tool's parameter list is wrong in both directions**

*The generated schema includes a `public` cache field that Claude shouldn't fill in, and it lacks a package-private field that Claude should. Must I change the modifiers? This is the Anthropic Java SDK.*

Leave the modifiers alone and annotate the two members. The SDK derives a JSON schema for the tool's parameters from the class that you pass to `addTool` on the beta `MessageCreateParams` builder. `@JsonIgnore` excludes a `public` field or getter method from that schema. `@JsonProperty` does the reverse: it includes a field or getter method that is not `public`.

```java
static class FindOrder {

    @JsonProperty
    String orderNumber;      // not public, now in the schema

    @JsonIgnore
    public String cacheKey;  // public, now left out
}
```

With these annotations, `orderNumber` is a parameter of the tool and `cacheKey` is not.